**Inclusion proof vs. consistency proof: which one do I need?**

They answer different questions about the Access Transparency transparency log (beta, Claude Compliance API). Both are checked against checkpoints, the signed statements that commit to the log's contents.

An inclusion proof concerns one event. It shows that the event is present, at its position, under a given checkpoint. Use it when you want to confirm that an event you were served is really in the log.

A consistency proof concerns two checkpoints. It shows that a newer one merely extends an older one you saved, by appending, with nothing removed or changed between them. Use it to confirm that the history you saw earlier is intact.